**Q: None of my instruction files is huge, because I split them up and pull them in with @-imports. Would Claude Code's large CLAUDE.md notice still pick that up?**

It can, from Claude Code 2.1.281 onward. Claude Code shows a notice at startup about large CLAUDE.md instruction files. Version 2.1.281 improved that notice so that it also counts instruction files together. As a result, a setup made of many mid-sized files and @-imports is caught when the files add up, even if each one is modest by itself. Splitting your instructions across imported files does not keep their combined size out of the check.